Marisol runs a small translation bureau and repeats the same email chores every week. She is trying Anthropic's email-agent demo, a local-only demo in the anthropics/claude-agent-sdk-demos repository, and wants to know what happens after a reusable operation has been written for her.

The demo's action-creator skill lists five steps. First, the agent discovers the action template, a TypeScript file in `agent/custom_scripts/actions/`, by reading the available actions during the conversation. Second, it creates an action instance by providing parameters that fit her situation. Third, that instance shows up as a clickable button in the chat. Fourth, Marisol clicks it, and the action executes with the pre-filled parameters. Fifth, a success or failure message appears in the chat. Of those five steps, the click is the one she performs herself.